**What are the stages of the Apollo plugin's `/apollo:prospect` skill, start to finish?**

There are seven, run in this order. First the skill parses the ICP, the ideal customer profile that you described. Second, it searches for companies, and third, it enriches the top companies from that search. The fourth step finds decision makers at those companies, and the fifth enriches the top leads among them. In step six it presents the lead table. The seventh and last step offers next actions. Companies therefore come before people: the skill settles on and enriches the businesses first, then looks for individuals inside them.